**Combining your email, calendar, and documents with the web**

A question may depend both on public information and on what sits in a person's Gmail, Google Calendar, or Google Docs. When those Google services are connected to Claude, a single question can set off an investigation that spans that internal context and the web. The feature responsible is Research, which has to be switched on before asking. It is offered to Pro, Max, Team, and Enterprise users of Claude on the web, Claude Desktop, and Claude Mobile, with web search enabled.